**`display_name` and `provider_config`: the two registration arguments**

`display_name` labels a key and `provider_config` locates it when a platform registers a Cloud KMS key for Enterprise Frontier Safeguards (EFS, beta) on Google Cloud. The config has the type `"gcp"` and the key's full path as `key_name`. Make this Python SDK call only after granting the EFS key service access to the key, and save the returned ID, which starts with `ekey_`.

```python
import anthropic

client = anthropic.Anthropic()

external_key = client.organization.external_keys.create(
    display_name="efs-google-cloud-us",
    provider_config={
        "type": "gcp",
        "key_name": "projects/KEY_PROJECT_ID/locations/LOCATION/keyRings/KEY_RING/cryptoKeys/KEY",
    },
)

print(external_key.id)
```